An operations engineer maintains an internal dashboard for a report-writing agent. When someone clicks refresh, the page should show what has happened in the run so far. Holding a live connection open for that button seems excessive, so she wants a request that returns the record.

Claude Managed Agents represents activity in a session as events, and they can be polled as well as streamed. The Python SDK's polling method is `client.beta.sessions.events.list`, which takes the session's ID:

```python
events = client.beta.sessions.events.list(
    session_id=session.id,
)
for event in events.data:
    print(f"{event.type}: {event.id}")
```

The events sit in the `data` attribute of the returned object. Each has a `type`, such as `agent.message` or `session.status_idle`, and an `id`. Her refresh handler can call this method and render one row per event from those two fields.